The console message loop in the Zoom plugin's Windows Video SDK guide runs after `joinSession()` in an application with no GUI. An outer `while (running)` loop wraps an inner `PeekMessage` loop, which stops on `WM_QUIT` and otherwise translates and dispatches each message so Zoom Video SDK callbacks fire. `Sleep(10)` avoids 100% CPU use.

```cpp
bool running = true;
while (running) {
    MSG msg;
    while (PeekMessage(&msg, NULL, 0, 0, PM_REMOVE)) {
        if (msg.message == WM_QUIT) {
            running = false;
            break;
        }
        TranslateMessage(&msg);
        DispatchMessage(&msg);
    }
    Sleep(10);
}
```